# Why a mark made under ZDR terms doesn't carry over to EFS

A platform that offers Enterprise Frontier Safeguards (EFS) on Claude Platform marks a customer's user profile to record that the customer is eligible. The terms that the platform had at the time of marking matter. A mark made while it had only the zero data retention (ZDR) terms leaves the customer's `storage` feature `inactive`, and the status can remain `pending`.

The problem can surface through refused requests. After a 400 approval error such as `human_review_exemption_not_approved` in a workspace with EFS on, the platform inspects the `storage` and `human_review_exemption` features. One that is still `inactive` after a few minutes leads to the question about the mark. Refusals that persist a few minutes after both turn `active` belong with the Anthropic account team instead.

The remedy is a new mark, and it has a cost: the customer's ZDR ends. Two things therefore come first. The platform completes its organization setup, EFS terms included, and it obtains the account team's confirmation that this customer can be marked for EFS. Nothing else happens until that answer arrives.

With confirmation in hand, the platform deals with live traffic by moving the customer's ZDR requests to 30-day retention or pausing them. Only then does it remove the old mark, mark the customer again and check their status. The customer's requests stay out of any workspace with EFS on until Anthropic has approved the user profile.

If the mark wasn't made under ZDR-only terms, the inactive feature has some other cause. The account team handles that, and a platform with no account team contacts the Anthropic sales team.